An HR manager wanted an AI helper to sort incoming employee requests, but the engineering backlog was months long and nobody on her team wrote code.

According to Arnab Bose, Asana's Chief Product Officer, building a custom Asana AI Teammate doesn't require engineering resources or technical expertise. An AI Teammate is an agent with its own Asana account. Bose described three steps in his Q&A with Anthropic: describe the role, give it instructions, and point it at the right projects. Her case matches one of his own examples, an HR team building a Teammate to triage employee requests. His other example was a compliance team standing one up to review submissions against regulatory checklists.